Whether users come back is measured, in the metrics-review skill of Anthropic's knowledge-work-plugins repository, by the share returning after 1, 7 and 30 days (D1, D7, D30), curves per signup cohort, the users or revenue lost per period (churn rate) and the churned users who return (resurrection rate). The skill files these under retention. Whether active users get value is measured by daily, weekly and monthly active users, the fraction of monthly users returning daily (DAU/MAU stickiness), core action frequency, session depth and feature adoption, which it files under engagement. Both are L1 health indicator categories.